**Worked example: requesting slides and transcript from a Zoom webinar over RTMS**

Suppose a backend should receive the audio, the shared screen and the transcript of a Zoom webinar through Zoom Realtime Media Streams (RTMS). The values below come from the `zoom-rtms` skill in the partner-built Zoom Plugin (anthropics/knowledge-work-plugins repository).

**Step 1: Look up the media flags.** RTMS media types are bitmasks, numbers that are merged with bitwise OR (written `|`).

| Media type | Flag |
|---|---|
| Audio | 1 |
| Video | 2 |
| Share | 4 |
| Transcript | 8 |
| Chat | 16 |
| All | 32 |

**Step 2: Pick the right flag for the shared screen.** Video (2) will not do. The skill stresses that screen share is separate from video and needs its own subscription. Its media flag is 4, and its messages use msg_type 16, whereas video uses msg_type 15.

**Step 3: Combine the flags.** The skill's own example is Audio+Transcript, and adding Share follows the same rule:

```
Audio + Transcript         = 1|8   = 9
Audio + Share + Transcript = 1|4|8 = 13
```

**Step 4: Sign the handshakes.** RTMS opens a signaling connection and a media connection, and each handshake requires a signature in this format:

```
HMAC-SHA256(clientSecret, "clientId,meetingUuid,streamId")
```

Because this stream is a webinar, the identifier is still `meeting_uuid`. The skill warns that it is not `webinar_uuid`. Had the stream come from a Video SDK session, `session_id` would replace `meetingUuid` in the signed string.